**Q: We got `invalid_grant` on a Linked billing code exchange after our session store returned the PKCE verifier from an older click. I've fixed the lookup. Can I replay the code?**

No, that code is gone. In Linked billing, a Claude Platform OAuth beta, sending the wrong verifier uses up the authorization code, and so does sending the wrong redirect URI. The customer has to approve again, which starts with a new pushed authorization request from your back end.

When diagnosing `invalid_grant`, consider four causes:

- The redirect URI was wrong. It must match the one in your pushed authorization request.
- The PKCE code verifier was wrong.
- The code expired, which happens after 5 minutes.
- The code was already used.